**Can the client object POST to an arbitrary path?**

*I was about to write a bare `fetch` call next to my Anthropic client for an undocumented Claude API route. Is there something neater in TypeScript?*

Yes. The client in the Anthropic TypeScript SDK exposes HTTP verb methods, including `client.get` and `client.post`, for undocumented endpoints. Give the method a path, then an object in which `body` holds the payload and `query` holds the query arguments:

```typescript
await client.post("/some/path", {
  body: { some_prop: "foo" },
  query: { some_query_arg: "bar" }
});
```

The benefit over a separate `fetch` call is that the request goes through your configured client. Options set on the client, retries among them, are respected for these calls, so you don't have to rebuild that behavior for one route.